**Q: I run a small lab. Has any research institute described what Claude changed for its staff day to day?**

The Garvan Institute of Medical Research, an Australian biomedical research institute, has. In a customer Q&A with Anthropic, its Chief Scientific Officer, Professor Sarah Kummerfeld, said that "Claude is really changing the way we think about the work that we do." The range she described ran from the most basic tasks up to large-scale analyses that people previously wouldn't have been able to do themselves.

She also described a gain for staff who were already technical. Those people were, in her words, "so much more efficient," which let them think about problems at a higher level rather than getting down in the weeds.